**Q: I'm new to this and mostly care about customer data and activity. Which parts of the Baremetrics plugin for Claude should I be looking at?**

Three tools in the Baremetrics plugin make up the customer group: `list_customers`, `get_customer` and `list_customer_events`. For events, the plugin also includes `list_events`. That leaves two tools with "events" in their names, `list_customer_events` and `list_events`, and they are separate entries in the plugin's tool list on the Claude marketplace. Customers and events are two of the six areas of Baremetrics SaaS analytics that the plugin covers, alongside metrics, subscriptions, plans and charges. Access to all of them is read-only.